**Who stops the clock on a wait?**

Your application does. The Claude API never ends a wait for you when Claude is waiting on an async tool result. Two numbers can feed your timer, and the lower one is the time limit. With neither present the wait is unbounded, which is a reason to think about a limit of your own. One number is Claude's optional `timeout_seconds` in the `wait` call's input. The other, which the API only reports to Claude, is the wait tool's `max_wait_seconds`.